**Claude Opus 4.6: lifecycle and position in the Opus line**

Claude Opus 4.6 was released on February 5, 2026, and now carries the status "Active (legacy)". It can still be called, but it is no longer the current Opus model. That role belongs to Claude Opus 5.6, and Anthropic suggests that users of Claude Opus 4.6 consider migrating to it. Retirement of Claude Opus 4.6 will come no sooner than February 5, 2027. That date is the earliest possible retirement, not an announced shutdown day.

Two dates describe what Claude Opus 4.6 knows. Its training data cutoff is August 2025. Its reliable knowledge cutoff, meaning the date through which the model's knowledge is most extensive and reliable, is May 2025. The reliable cutoff is the better guide when judging whether the model can be trusted on a recent topic.

Set beside its successor, Claude Opus 4.6 is both older in knowledge and more expensive. Claude Opus 5.6 has a reliable knowledge cutoff of October 2026 and costs $4 per million input tokens and $20 per million output tokens, against $5 and $25 for Claude Opus 4.6. The size limits match: each model has a 1M-token context window and a 128K-token maximum output on the synchronous Messages API.

Thinking differs between the two. With adaptive thinking, the model decides how much to think, steered by the effort parameter. Claude Opus 5.6 has adaptive thinking always on. Claude Opus 4.6 supports adaptive thinking as well, and on it the older extended thinking mode, in which the developer sets `budget_tokens` manually, is deprecated.